A sysadmin at a nonprofit is scripting Claude budget checks with cURL. He has his admin key in place, wants to know what else each call must carry, and wonders what to send support if a call fails in a way he cannot explain.

His script targets the Spend Limits API, available to Claude Enterprise organizations only. Every request to it must send the `anthropic-version` header. With cURL he adds that header himself, alongside the Enterprise Admin API key in `x-api-key`. The Anthropic SDK and the `ant` CLI send `anthropic-version` automatically.

When something goes wrong, the error response follows the standard Claude API error shape, so error handling written for that shape carries over. The response body includes a `request_id`, which he should quote when contacting support. He updates the script to log that value on every failure.